**Q: There's a serious clinical event we care about, but it will probably be too rare in our trial to show a difference. Where does it go in the NIH/FDA template from the anthropics/healthcare clinical-trial-protocol skill?**

It fits the Tertiary/Exploratory tier of Section 3, Objectives and Endpoints. The template says exploratory endpoints should be specified and may include clinically important events expected to occur too infrequently to show a treatment effect. They may also include endpoints that for other reasons are thought less likely to show an effect but are included to explore new hypotheses. The matching tertiary/exploratory objectives serve as a basis for explaining or supporting the findings of primary analyses and for suggesting further hypotheses for later research.